**Q: Does the productivity plugin keep one global task list in my home folder?**

No. The task-management skill in Anthropic's productivity plugin (repository anthropics/knowledge-work-plugins) ties the list to the folder you are working in. Its instruction, set in bold, reads: "Always use `TASKS.md` in the current working directory." Two cases follow from that rule. If `TASKS.md` already exists in the current working directory, Claude is told to read from it and write to it. If the file doesn't exist there, Claude is told to create it from the skill's template, which has a `# Tasks` heading and the sections Active, Waiting On, Someday and Done.